**A bare `Killed` line with no explanation from the Claude Code installer**

A lone `Killed` from the shell, with nothing after it, was all that the Claude Code install script for macOS and Linux used to show if its `claude install` step was terminated. The explanatory line `Installation was killed before it could finish`, which includes the exit code, was absent from that output. This older behavior applied to the script before Claude Code v2.1.200.